**Unattended runners and older Claude Code versions behind a gateway**

Two groups of machines need different settings when an organization moves its LLM gateway to company-account sign-in. The first runs a Claude Code version earlier than v2.1.347, which disregards the sign-in setting; an existing credential like `apiKeyHelper` stays in place there until the update happens. The second has no person available to sign in, as with self-hosted runners and CI runners. On those, the administrator leaves out `inferenceIdpOidc`, and for CI runners sets a credential as the replacement.